"Lights off." "Set it to 21 degrees." A smart-home voice helper on Claude Fable 5.1 lives on commands like these, and its developer recorded fifty such sessions to test whether her history trimming harms earlier reasoning. Searching the recordings, she finds no reasoning at all and suspects her logger.

The logger may be fine. Claude Fable 5.1 at its default effort often answers a short turn with no `thinking` block, so a test set of short exchanges can carry no thinking anywhere. Preserved thinking, the Claude API check that matches replayed `thinking` blocks to the conversation that produced them, then has nothing to examine, and a replay shows zero breaks whatever the trimming does.

For a capture made to test the harness, she should use tasks that need reasoning or raise `output_config.effort`, leaving everything else as production sends it.